**Q: Can I get Claude Code to stop using `~/.claude` and keep its stuff in a different directory?**

Yes, set `CLAUDE_CONFIG_DIR`. By default Claude Code keeps its home-directory files in `~/.claude`, the `.claude` folder in your home directory, which on Windows is `%USERPROFILE%\.claude`. Once `CLAUDE_CONFIG_DIR` is set, Claude Code stores three things in the location you chose instead: your settings, your session history and your plugins.

The settings in question are the home-directory ones, such as the user file normally found at `~/.claude/settings.json`, which holds your personal preferences for every project on the machine. After setting `CLAUDE_CONFIG_DIR`, look for your settings in the new location rather than in `~/.claude`.